A history that works on one Claude model can be an unacceptable request shape on the next one in the route. Consider a conversation that changed its tools through system messages and is then sent to Claude Sonnet 5 on the Claude API. That model isn't listed on the Mid-conversation system messages page, so it doesn't take `role: "system"` messages in the history, and the features tied to them are ruled out too. Those features are `tool_addition`, `tool_removal` and `clear_at`.